**Making Claude API spans part of your own traces**

An application that already records OpenTelemetry traces can have Claude API activity appear within them. What creates the link is where the call is placed: start a span of your own, make it current, and invoke the Anthropic Java SDK while it is active. The result is a hierarchy with your span on the outside, the SDK span beneath it, and the API span innermost.